**Q: New to async tools on the Claude Messages API. What should I actually write in the `content` of a result with `status: "running"`?**

State that the work is still in progress, and include whatever identifies it, such as a job ID. Claude needs that ID if another of your tools accepts one, for example a tool that cancels the work. When several calls run at once, put the ID in each late result too (a late result is a further `tool_result` that you send for the same call). Repeating it can help Claude match output to the right call.

```json
{ "type": "tool_result", "tool_use_id": "toolu_01", "status": "running", "content": "Test run job-7 is still running." }
```

The late result could then begin with "Test run job-7:" before the outcome.